**Do Cowork and Code tab sessions count as `"gateway"`?**

Signing Claude Desktop in through a Claude apps gateway does not always make its Cowork and Code tab sessions match `"allowedProviders": ["gateway"]` (Claude Code v2.1.285 or later). They match as is when the user's gateway policy delivers settings under the `code` key. Users without such a policy need two additions to `managed-settings.json`: the gateway's URL pinned in `env` as `ANTHROPIC_BASE_URL`, and one more list value, `"customEndpoint"`.

```json
"env": { "ANTHROPIC_BASE_URL": "https://claude-gateway.internal.example.com" },
"allowedProviders": ["gateway", "customEndpoint"]
```